**Getting 401 from the Claude Tag API. Which key does it want, and where does it go?**

It wants an Enterprise Admin API key, sent in the `x-api-key` header. A `401` has two causes: that header is missing from the request, or the API doesn't recognize the key that you put in it.

Confirm that your client actually sends the header and that the value is the key you intended. The API is a beta for Claude Enterprise organizations, so requests also carry the beta header:

```text
x-api-key: <your Enterprise Admin API key>
anthropic-beta: experimental-claude-tag-2026-10-21
```

Leaving out the beta header produces a `404`, so it isn't what causes your `401`.